SVG files can contain executable JavaScript, so anything consuming a Model Context Protocol (MCP) icon SHOULD handle SVGs with appropriate precautions. A second recommendation concerns origin: icon URLs SHOULD be checked so that they come from the client's or server's own domain or a trusted one. Both cautions in the 2026-07-28 schema apply to the URI that locates the image, whether an HTTP/HTTPS URL or a Base64 `data:` URI. That URI is the `src` field of `Icon`.

```typescript
interface Icon {
  src: string;  // HTTP/HTTPS URL or data: URI with Base64 image data
  mimeType?: string;
  sizes?: string[];
  theme?: "light" | "dark";
}
```